**Successor to Claude Instant?**

*Need the exact model ID for the Claude API.*

Use `claude-haiku-4-5-20251001`, which is Claude Haiku 4.5. Anthropic lists it as the recommended replacement for all three Claude Instant models: `claude-instant-1.0`, `claude-instant-1.1` and `claude-instant-1.2`. The point release you were on makes no difference to the recommendation. Those Instant IDs were retired on November 6, 2024, meaning that they are unavailable and that requests naming them fail, so keeping one as a fallback gives you nothing on the Claude API. Once the ID is swapped, run your application's tests against Claude Haiku 4.5 to see how it handles your tasks.